**We call Claude through a cloud provider. Can we still offer EFS to our customers, and how mature is it there?**

Offering Enterprise Frontier Safeguards (EFS) to customers is available on five platforms, with beta status on all of them:

- Claude API
- Claude Platform on AWS
- Amazon Bedrock (bedrock-runtime)
- Claude Models on Google Cloud (Anthropic managed)
- Claude Models on Google Cloud (Google managed)

It's available under your agreement with Anthropic, such as the Commercial Terms of Service and the Service Specific Terms, and your company needs Anthropic's approval. One exception affects cloud users: with a Business Associate Agreement (BAA) with Anthropic, EFS isn't currently available on Amazon Bedrock or on the Google managed platform.